**When a mapping counts as confirmed**

Only after the connector has been tested on real data, at Step 10, may a field mapping be marked *confirmed*; lacking instance evidence, it stays *proposed*. Status is one of seven items kept for every mapped field. The others are where the field came from, its original value and unit, where it is meant to go, the required transform, the role that confirms it, and any open question. Fields that fit nowhere honestly appear as unmapped with an explanation. Anthropic's Claude for Manufacturing plugin sets these rules in its `custom-connector` skill.